**Repair procedures that load when needed**

Bleeding hydraulic brakes, truing a wheel and updating e-bike firmware each have a long house procedure at a bicycle repair chain. The developer of the mechanics' Claude agent pasted all of them into the system prompt, so a question about tire pressure carries pages of unrelated steps.

Skills are meant for task-specific instructions that Claude should load only when relevant. Each skill is a folder containing a `SKILL.md` file:

```
brake-bleed/SKILL.md
wheel-truing/SKILL.md
ebike-firmware/SKILL.md
```

By default only each skill's description sits in context. When a mechanic asks about a spongy brake lever and the task calls for the procedure, Claude reads the full brake-bleed file. The other two files stay unread, and the fixed context holds short descriptions in place of whole procedures.